**Turning a claude.ai chat into a local coding session**

A discussion begun as a claude.ai chat can become a new local session, one that runs on your machine, in the Claude Desktop Code tab. A successful transfer archives the chat, and Claude Code keeps a copy on your computer that deleting the chat doesn't remove. The archiving is reversible: **Move back to Chat** in the session menu brings the chat back without removing the Code session. The option is being released gradually. Where it's available, right-click the chat in the sidebar's chat list and choose **Move to Claude Code**.